**Getting all of the Claude Code CLI's stderr in TypeScript**

Debugging a Claude Code process that ended unexpectedly can take more than the last part of its stderr, yet that last part is all the TypeScript Claude Agent SDK puts into its exit error, and only when the CLI wrote something there. The whole stream is available through a callback named `stderr` in the query options:

```typescript
const options = { stderr: (output) => console.error(output) };
```

A nonzero exit yields `Claude Code process exited with code N`, while death by signal yields the similarly shaped `Claude Code process terminated by signal <name>`.